**Worked Example: Matching an Analyst's Task to Claude Cowork**

Consider an analyst who has to prepare a slide deck from figures kept in a spreadsheet. Some background material sits in a folder on her computer, some in Google Drive, and a related discussion took place in Slack. The steps below check this task against Anthropic's April 2026 description of Claude Cowork.

**Step 1: Check the audience.** Claude Cowork takes the agentic capability that Claude Code gave developers and brings it to the desktop for everyone else at a company. Analysts are among the roles Anthropic names, along with lawyers, account executives and marketers.

**Step 2: Check where the material is.** Anthropic says Claude Cowork "meets work where it already lives." That means local files and folders, connected apps like Slack and Google Drive, and the browser. The folder on her computer falls under the first category, while the Drive files and the Slack discussion fall under the second.

**Step 3: Check the move from spreadsheet to slides.** Claude Cowork can carry context across spreadsheets and slide decks in a single workflow when it is paired with Claude for Excel and Claude for PowerPoint. The pairing is the condition, so this part of the analyst's task depends on those two products.

**Step 4: Check for customization.** If the analyst wants Claude fitted more closely to how she works, Claude Cowork offers plugins, skills and commands. According to Anthropic, these three make Claude more capable and more customizable to a user's work environment.